**Two modules, one kind of content**

A chat product often splits its Claude API work between a module that consumes streamed output and a module that assembles the conversation for the next call. Once thinking is enabled, both modules touch the same content. The stream consumer needs the defined way this content streams, and the request builder needs the defined way of returning it to the API. That content consists of thinking blocks and redacted thinking blocks, and Claude Platform specifies both procedures for them.